**Q: My guess is that each Canopy Lambda handler defines its own validation rules for incoming requests. Did I get that right?**

No, validation comes from the shared package. In Phase 2b of the Canopy build plan (Anthropic's archived anthropics/riv2025-long-horizon-coding-agent-demo repository), project handlers import `CreateProjectSchema` from @canopy/shared and validate with `.parse()`. Issue handlers, which cover CRUD plus bulk update, are likewise all validated via shared schemas.

The phase builds the backend in sequence. It starts with a Lambda handler router in index.ts that dispatches to handler modules, followed by DynamoDB client helpers in db.ts. Project and issue handlers come next, then sprint handlers for create, start and complete using a state machine, and then board, comment and search handlers. The check is that all handlers compile and unit tests pass.